Early start in Claude Desktop on 3P means that a new session starts while the user types the first message. Tasks can start early in Claude Desktop 19.56994.0 or later. Code sessions can start early in 19.28495.1 or later, in a folder on the device that the user already trusts. A Code session with the worktree option on, or one run through a corporate launcher, still starts at the first message.